Writes to the Claude API prompt cache come in two prices, set by the entry's lifetime. A 5-minute cache write costs 1.25 times the model's base input price, and a 1-hour cache write costs 2 times that price. Claude Opus 5.6 illustrates the pattern per million tokens (MTok): $4 for base input, $5 for 5-minute writes, $8 for 1-hour writes, $0.20 for cache hits and refreshes, and $20 for output.